**Host restrictions don't control what a sandbox sends**

Limiting which hosts are reachable is different from limiting what gets sent to them, and the `cma-sandboxes` Helm chart for self-hosted Claude Managed Agents (beta) does only the first. One consequence is an exit through the Claude API itself. Using its own Developer API key, code in a sandbox can make API calls that invoke features contacting other servers, such as the MCP connector, and data leaves that way. The host that provides this route is `api.anthropic.com`, and the chart leaves it unprevented.